**Questions and answers about Claude's Clinical Trial Protocol Draft Generation skill**

*Who was this demo skill built for?*
Its intended users work in regulatory affairs at pharmaceutical companies and medical device companies. Their tasks are drafting clinical trial protocols and determining a regulatory pathway.

*Do I have to program anything first?*
The skill is designed so that these professionals can do the work without writing code from scratch. It is still a sample skill, so expect to review it and adjust it to your workflow.

*What format does the protocol follow?*
The formal FDA/NIH template for IND (Investigational New Drug) and IDE (Investigational Device Exemption) protocols. What the skill writes against that template is a full protocol in its initial draft.

*How does it handle the treatment arm?*
The skill determines the treatment arm with a statistically significant sample size calculator.

*If I'm not writing code, why does a code execution setting matter?*
It is the setting to check when the upload controls are missing in Claude.ai. An individual user who wants to upload the `clinical-trial-protocol-skill` ZIP file and sees neither skills nor the Add option, or is missing just one of them, should search Settings for "Code execution" and make sure it is on.

*What if my account belongs to a Team or Enterprise plan?*
In that case, a missing skills area or Add option is a matter for your team admin, so contact them.